**Q: My handler for Claude's code execution tool has two branches, success and error. Is that complete?**

You're missing one. In a beta Claude Messages API response (`POST /v1/messages`), a `code_execution_tool_result` content block has a `tool_use_id` and a `content` field with three possible types: `code_execution_result`, `encrypted_code_execution_result` and `code_execution_tool_result_error`. In Python, over the parsed JSON:

```python
content = block["content"]
kind = content["type"]
if kind == "code_execution_result":
    print(content["stdout"])
elif kind == "encrypted_code_execution_result":
    print(content["return_code"])
elif kind == "code_execution_tool_result_error":
    print(content["error_code"])
```

In the last branch, `error_code` is one of four values: `invalid_tool_input`, `unavailable`, `too_many_requests` or `execution_time_exceeded`.